Suppose two threads in a Claude Managed Agents (beta) session run over the same 10 seconds. Counting the time when any thread was running gives 10 seconds, and summing each thread's own active time gives 20. The session reports both measures. The sum of the threads is `active_seconds` in the `stats` object. The figure that counts overlap once, and on which runtime cost is priced, is `usage.active_seconds`.